A task tracker built with Claude may suit the team that made it while another team needs different stages or approvals. Someone on the second team can take a private copy of the tracker and explain the differences to Claude. On Claude's Explore page, where coworkers share such artifacts, the choice that creates this private copy is labeled "Make your own." If the user likes the work, the creator's other shared artifacts can be viewed as well.